**Q: How do I keep a copy of a live artifact before I delete its chat in Claude Desktop on 3P? I remember a Download as PDF option but can't find it.**

That option belongs to versions before Claude Desktop 20.3155.0, where you open the live artifact, click **⋯**, and then click **Download as PDF**. In 20.3155.0 and later, open the artifact, click **⋯**, select **Export**, and click **PDF**.

The PDF shows the page as it looks at that moment and isn't interactive. Designs and slide decks are handled separately: export each design or deck to a file. Since deleting a chat deletes the live artifacts, designs, and decks made in it, open each saved copy and check it before you delete.